# Questions and answers: quotes in Claude prompts for long documents

**My document is very long. What should Claude do with it first?**

When a task involves a document of more than 20k tokens, have Claude pull out word-for-word quotes before it starts the task itself. The response is then anchored in the real text, which reduces hallucinations (output that is factually wrong or that conflicts with the supplied context).

**What does such a prompt look like?**

It has an extraction step followed by an analysis step. This version reviews a city's transit plan:

```text
Review this transit plan for its effect on bus service.
<plan>
{{PLAN}}
</plan>

1. Extract exact quotes from the plan that are most relevant to bus
service. If you can't find relevant quotes, state "No relevant
quotes found."

2. Use the quotes to analyze the effect on bus service, referencing
the quotes by number. Only base your analysis on the extracted quotes.
```

**What happens when the document says nothing on the topic?**

Step one covers that case by giving Claude a fixed statement, "No relevant quotes found."

**What constrains the second step?**

Two rules do. The analysis points to quotes by their numbers, and it rests on the extracted quotes alone.

**How can a reader audit the result?**

Citation is a basic technique in its own right: ask Claude to name a quote and a source for every claim it makes. The response becomes auditable, because each statement comes with the evidence offered for it.

**Is the output then guaranteed to be correct?**

No. Quotes and citations lower the rate of hallucination significantly without eliminating it, so validate critical information, above all for high-stakes decisions.